**Q: Where do the Google Cloud settings fit when the `ant` CLI picks credentials? I have one of those variables set and also an active profile.**

The Google Cloud settings rank above your active profile. In the `ant` CLI, the settings for Claude Models on Google Cloud (Anthropic managed) sit after the Workload Identity Federation environment variables and before the active profile, the named configuration resolved from `<config_dir>/active_config`.

There are three such settings: the project, the workspace ID, and the location. You provide them through the `--google-cloud-*` flags or the `ANTHROPIC_GOOGLE_CLOUD_*` variables. Setting any one of them is enough for the CLI to use them, provided no higher-ranked source wins first. With these settings in effect, `ant` obtains its credential from Google Application Default Credentials.